**Troubleshooting: Parallel Claude Code Instances Leave Conflicting or Invalid Code**

**Symptom.** Two or more Claude Code instances are running in the same project directory on different tasks. The code they leave behind conflicts or is invalid.

**Cause.** This is a file conflict, the main pitfall of running instances in parallel. Each instance is unaware of the others' activity, so several may modify the same files at the same time.

**Fix.** Stop sharing the directory. Give every instance a separate workspace containing its own copy of the project, let it make changes there in isolation, and merge those changes into the main project afterward.

In a project managed by Git, a worktree provides that workspace. A worktree is a complete copy of the project in a separate directory, corresponding to its own branch. You can hand the setup to Claude Code with a prompt like this one:

```
Create a git worktree named feature_a in the .trees folder.
Stop if it already exists.
Symlink .venv into it.
Launch VS Code in that directory with "code".
```

The symlink step covers dependencies that Git doesn't track, with `.venv` as the example here. The last line opens a new VS Code instance in the worktree directory, where the separate Claude Code instance runs. Repeat the prompt with a different name for each additional task.

**Getting the work back.** Isolated changes stay on the worktree's branch until you bring them over. When an instance finishes its feature, commit the work and merge it into the main branch. This is the same kind of merge you would do for any normal Git branch.